"A control was attested as Failed" is a sample rule for a security information and event management (SIEM) system that stores Security posture activities from the Compliance API Activity Feed. Its alert tells someone to follow up on the control.

```sql
type == "org_security_control_attestation_updated"
AND status == "control_failed"
AND actor.type != "system_actor"
```

Activities from a `system_actor` are left out, since an automatic change such as a lapse (an attestation that ended) carries the earlier `status` forward and is not a new attestation.